**The Allow prompt for running without a sandbox (Claude Science over SSH)**

The **Allow** prompt for unsandboxed code appears in Claude desktop app version 19.28495 or later when Claude Science's sandbox can't start on a machine connected over SSH. Claude can run analysis code there without the sandbox, and you select **Allow** when the app asks to do so. The app raises this question only in chats that you write in the desktop app. It doesn't ask in the new version of projects, and it doesn't ask in most chats on Team and Enterprise plans.